**I'm loading a 300,000-token product manual into Claude Haiku 5.5 and caching it for repeated questions. Which prices should I plan around?**

A prompt that size falls in Claude Haiku 5.5's tier for prompts over 100,000 tokens. Per million tokens, input there costs $0.50 and output costs $2.50.

Since you're using prompt caching, which stores prompt content for reuse, three more rates matter. Writing to the 5-minute cache is $0.625 per million tokens, writing to the 1-hour cache is $1, and reading from the cache is $0.05.

The $0.10 input and $0.50 output figures often quoted for Claude Haiku 5.5 belong to prompts of up to 100,000 tokens, so they don't describe this workload.